**Q: Help desk here! People keep asking why an MCP server their admin set up wants them to log in again in Claude Desktop. What triggers that?**

There are two groups of causes. The first is an administrator's edit: users sign in to a managed MCP server again after the entry's `url` or `oauth.scope` changes.

The second group concerns tokens, and the user sees **Reconnect** in these situations:

* The authorization server rejects the refresh token or the OAuth client, for example with `invalid_grant` or `invalid_client`.
* An access token from a browser sign-in expires, and there is no refresh token to renew it.

Ask the administrator first whether either setting was recently changed.